"Accept the terms" and "Contact your account team" are the two opening steps, in that order, for a company setting up Enterprise Frontier Safeguards (EFS) for its customers on Claude Platform on AWS or Claude Models on Google Cloud (Anthropic managed). In the first, an admin uses the Verification Portal. In the second, the company asks its Anthropic account team for the rest of the setup steps, which it begins only once the team confirms that the organization can offer EFS.